Claude Tag setup has stalled at a veterinary chain because Slack shows **Unapproved permissions requested** for the Claude app. Omar, a Slack workspace admin, is asked to clear it and wants to know whether the route he picks matters.

He has two options:

* In Slack, go to **Settings & administration** → **Manage apps** → **App requests** and approve the Claude request.
* Open Claude for Slack (`claude.com/claude-for-slack`), click **Add to Slack**, and approve the consent screen.

Both routes grant the same permissions, and neither needs the app uninstalled first, so Omar can use whichever is closer to hand. To confirm the approval, he sends `@Claude connect`. Success looks like a reply containing a pairing code, the code that links the workspace to a Claude organization, with no further mention of the installation.